A partner at an advisory firm needs AI help that knows a field deeply. Some jobs are routine financial analysis, while others need legal and financial views to line up. He assumes expertise always means a team of AI agents.

Anthropic's "Building Effective AI Agents" guide says otherwise for the first case. For a single domain with established workflows, it recommends a single agent with specialized Skills, which equip an agent with domain-specific expertise. Skills provide deep expertise without the complexity of multi-agent coordination, so the guide suggests considering this option before jumping to multiple agents.

The recommendation changes when multiple distinct domains must coordinate, and the guide's example is legal review coordinating with financial analysis. Here it recommends a multi-agent system in which each agent has appropriate Skills, providing both specialization and coordination. The partner's joint jobs match this second case.